**Q: I'm new to the memory store endpoints. What values should I put in the beta and version headers when deleting a memory?**

The example requests for the Claude API's Delete a Memory endpoint, a beta endpoint, send these two headers:

```bash
-H 'anthropic-version: 2026-10-21' \
-H 'anthropic-beta: agent-memory-2026-07-22'
```

So the beta value is `agent-memory-2026-07-22`, and the version value is `2026-10-21`. That pair is identical in all three curl examples: `api.anthropic.com`, Claude Platform on AWS, and Google Cloud (Anthropic managed). Both headers are listed as optional for this endpoint. The things that change across those platforms are the URL and the authentication, plus an `anthropic-workspace-id` header in the AWS example.